**`claude remote-control` exit statuses**

`claude remote-control` is the Claude Code command that runs Remote Control. Claude Code 2.1.325 (November 13, 2026) changed how the command reports its ending. It began exiting with status 4 when it stops by itself and with status 69 when it can't register. Single-session runs were the exception to the first rule and kept exiting 0. The stated purpose was to let a service manager start the command again.

```
claude remote-control
```